A telescope-booking site for an astronomy club runs on coroutines. To ask Claude for stargazing tips, its developer pushed an ordinary client into a thread pool and now maintains glue code around every call.

The Anthropic Python SDK has a client intended for asynchronous code: `anthropic.AsyncAnthropic()`. It can be constructed directly:

```python
import anthropic

async_client = anthropic.AsyncAnthropic()
```

It can also be opened as an async context manager, Python's `async with` form:

```python
from anthropic import AsyncAnthropic

async with AsyncAnthropic() as client:
    ...
```

By default it reaches the Claude API over the httpx2 backend, `httpx2` being the HTTP library that `anthropic` has used since version 1.0. High-concurrency workloads have another option: installing `anthropic[aiohttp]` and passing `http_client=DefaultAioHttpClient()`.